Seating charts at a community theater are being redrawn, and the box office bot's lookup tool should tell Claude so whenever it returns show details. The developer appends a loose sentence to the tool's output and gets a validation error.

That output uses `search_result` blocks, the Messages API format for citable content with a source and title. A `tool_result` containing any of them cannot also hold a standalone `text` block. The remark belongs inside the `content` array of one of the search results, as an additional text block:

```json
{
  "type": "tool_result",
  "tool_use_id": "toolu_01A09q90qw90lq917835lq9",
  "content": [
    {
      "type": "search_result",
      "source": "https://example.com/shows/spring-musical",
      "title": "Spring Musical",
      "content": [
        { "type": "text", "text": "Performances run Friday through Sunday." },
        { "type": "text", "text": "Note: the seating chart is being revised." }
      ],
      "citations": { "enabled": true }
    }
  ]
}
```

In that position the note is valid and becomes citable too, so Claude can reference it like the show details. Search results work on every Claude model.